A sample `tests.json` shows how a Claude agent can record test state in two layers: per-test entries in a `tests` array, and top-level counts named `total`, `passing`, `failing` and `not_started`.

```json
{
  "tests": [
    { "id": 1, "name": "authentication_flow", "status": "passing" },
    { "id": 2, "name": "user_management", "status": "failing" },
    { "id": 3, "name": "api_endpoints", "status": "not_started" }
  ],
  "total": 200,
  "passing": 150,
  "failing": 25,
  "not_started": 25
}
```

Its companion, `progress.txt`, lists the fixes finished in a session, points to "test #2" as the next step, and notes that tests should not be removed.